**Do I have to hook up my website builder or an analytics account before Claude can audit my site for search?**

No. The seo-ai-visibility skill, part of Anthropic's Small Business plugin in the GitHub repository anthropics/knowledge-work-plugins, includes an audit checklist for a website's search and AI visibility, and that audit runs on any public website with no connector. A connector here means a link between Claude and one of your business tools. The method is simple: Claude fetches the pages, reads the HTML and records what is there. The checklist lays out everything to check during that crawl and how to rank the findings that come back.